At a property management firm, an office manager creates a scheduled task in Claude Desktop to summarize maintenance requests each morning. She never picked a mode for it, yet it starts differently from the tasks she remembers creating earlier, and she asks the administrator why.

The answer lies in the managed setting `autoModeEnabled`, which the administrator had set to `true`. Claude Desktop v19.56994.1 (2026-12-22, also covering 19.56994.0) changed it: when the value is `true`, new scheduled tasks start in Auto mode, and so do projects with a main chat. Auto mode is the mode in which a safety check makes some decisions in place of an approval prompt.

An administrator who wants scheduled tasks to begin this way sets `autoModeEnabled` to `true` and runs that release or later.